**Worked example: a small-business owner with no regular attorney sets up ai-governance-legal**

Suppose the owner of a small US business installs the `ai-governance-legal` plugin from Anthropic's `claude-for-legal` repository and starts its setup skill:

```
/ai-governance-legal:cold-start-interview
```

The interview's opening explains that the plugin will help with AI impact assessments, vendor AI reviews, use case triage and keeping an eye on regulatory changes, and that it first needs ten to fifteen minutes to learn what kind of AI governance shop it is working with.

Asked who will use the plugin, the owner picks option 3, a non-lawyer without regular attorney access. Every output will therefore carry the header "RESEARCH NOTES — NOT LEGAL ADVICE." A lawyer would have received "PRIVILEGED & CONFIDENTIAL — ATTORNEY WORK PRODUCT."

The skill then has Claude say, once and not on every output, that all features remain available but that results will be research for attorney review. In place of "GREEN — sign it," the owner will get "here's what I found and here are the questions to ask before you sign." The script says this is not a disclaimer. It separates what the plugin is good at, namely research, organization and structure, from licensed legal judgment about the owner's specific situation, which a tool can't give. In the script's words, "A few hours of a lawyer's time at the right moment is usually cheaper than the mistake."

Because the answer was option 3, referral advice follows. The fastest starting point named is the professional regulator's referral service, which for this US owner is the state bar, and the script notes that many such services offer free or low-cost initial consultations. It points small businesses to local law school clinics and SCORE mentors, and individuals to legal aid organizations.